**I assumed an MCP App is just a static thing the host displays, so there's no real communication to standardize. Am I wrong?**

That assumption is mistaken. MCP Apps is the official Model Context Protocol extension for interactive user interfaces, and interaction is something the MCP Apps Working Group explicitly works on. The group calls this area the app interaction model, meaning the protocol that governs how three parties interact: the user, the app, and the host. Bi-directional messaging and app tools are two examples of what it covers. Because it is in scope, technical design questions about this interaction protocol are settled by consensus within the working group.